**What `e2e-stop-hook-capture.sh` does**

`e2e-stop-hook-capture.sh` is the Stop hook script for testing Claude Code self-hosted environments (public beta, Team and Enterprise plans). It requires `jq` and appends the turn's final reply to a file, where `$sid` is the session ID:

```sh
jq -r '.last_assistant_message // empty' >> "$E2E_REPLY_DIR/$sid.txt" 2>/dev/null
exit 0
```

The script always exits 0, so it never fails the turn. `last_assistant_message` is absent when the final assistant turn had no text, such as a tool-use-only turn; `// empty` turns that case into a zero-byte write instead of the literal string "null".